`zoom_rooms:read:background_library_content:admin` is the granular OAuth scope for reading the Zoom Rooms background image library's content, according to the Zoom plugin's granular scopes reference in anthropics/knowledge-work-plugins. Three endpoints map to it: Get Zoom Rooms background image library content, List Zoom Rooms background image library contents, and List default Zoom Rooms background image library contents.

```
zoom_rooms:read:background_library_content:admin
```